An untracked lockfile is never saved by the commit step of an `ant apply` GitHub Actions workflow, which is why the initial apply of your Claude API resource files happens on your machine with the `ant` CLI, followed by a commit of `claude-lock.json`, before the workflow is switched on. After that, the step handles three cases. No change ends it early through `git diff --quiet claude-lock.json && exit 0`. A change is recorded by `git commit -am "Update claude-lock.json [skip ci]"`. A `main` branch that moved during the apply is handled by `git pull --rebase` ahead of `git push`.